Months ago, Yusuf, an events planner, gave Claude in Outlook standing permission to use his Microsoft 365 tools. A colleague will borrow his computer next week, and he wants those tools out of Claude's reach.

Claude for Outlook lets him switch the connector off: he selects the + button at the message box, then "Connectors", and turns off Microsoft 365. From then on, the add-in stops offering that connector's tools to Claude on this device. If Claude still makes a call to the connector, the add-in refuses it.

Switching off does not reset the permission. The connector's "Always allow" choice, which lets Claude act without an approval card for each action, stays saved on the device. As soon as Yusuf or his colleague switches the connector back on, the choice applies again. Only deleting the add-in's data on the device removes it.